Reaching the usage limit on Claude Pro ordinarily means waiting for the session to reset before continuing. A subscriber in that position can carry on without the wait by upgrading to the Max plan. The move from Pro to Claude Max begins usage anew on the Max limits from the moment of the upgrade.